Sometimes the files that Claude needs sit in a directory other than the current one, such as a neighboring folder of shared code. Claude Code grants file access to such directories through the `permissions.additionalDirectories` key. All four kinds of settings file accept it: managed settings from an organization, a project's `.claude/settings.json`, the local `.claude/settings.local.json`, and a user's `~/.claude/settings.json`.